`Anthropic`, imported from `"@anthropic-ai/sdk"`, is the client class of the Anthropic TypeScript SDK. Writing `new Anthropic()` produces a client for the Claude API, and its `messages.create` method is awaited to get Claude's reply. The method takes one object with `model`, `max_tokens` and `messages` properties.

```typescript
import Anthropic from "@anthropic-ai/sdk";

const client = new Anthropic();

const message = await client.messages.create({
  model: "claude-opus-5-6",
  max_tokens: 1000,
  messages: [{ role: "user", content: "How do tides work?" }]
});
```